Before automating Safety Case handling, a developer might ask whether the choice of Claude model or cloud changes anything about support. For Messages API traffic, all models are covered, whether the organization works through the Claude API, Claude Platform on AWS, or Claude Models on Google Cloud (Anthropic managed). The interface that provides this coverage is the Safety Cases API. No model has it at a status other than beta.